**Restricting tools through a Claude apps gateway policy**

Leaving a tool out of an `allow` list doesn't block it on a Claude apps gateway, because `allow` only auto-approves the listed tools. To restrict one, such as WebFetch, add a `deny` rule under `permissions`. That key goes in a policy's `cli` block, which can also carry `availableModels` and `env`. The policy's `match` picks who it covers: `{ groups: [contractors] }` for an identity provider group, or `{}` as the catch-all. Policies are listed under `managed.policies` in `gateway.yaml`.

```yaml
managed:
  policies:
    - match: {}
      cli:
        permissions:
          deny: ["WebFetch"]
```